**Decision guide: does AMD Skills cover your task?**

The Claude marketplace carries a plugin called AMD Skills, which packages AMD's verified Agent Skills together. Its page is claude.com/marketplace/plugins/amd-skills. The questions below match a piece of work to the four task areas in the plugin's description.

*Do you want higher inference throughput?* Inference is the running of a trained model to produce output, and throughput is the amount of that work completed over time. AMD Skills uses Hyperloom to optimize it.

*Do you need to serve a large language model (LLM) on AMD Instinct GPUs?* The plugin covers this task with vLLM. Keep the two tool names apart when you plan the work, because vLLM is listed for serving and Hyperloom is listed for throughput optimization.

*Are you investigating performance?* The plugin's analysis task has two subjects, GPU kernels and PyTorch traces, and it examines the performance of both.

*Should image or audio go through local AI?* AMD Skills includes routing of image and audio through local AI, and the hardware named for that task is Ryzen AI.

A yes to any of these four questions means the task falls within the plugin's stated scope. A project can also match more than one. For example, someone who serves an LLM on AMD Instinct GPUs and also wants to optimize inference throughput would find the vLLM task and the Hyperloom task in the same AMD Skills plugin.